**Decision guide: grade by code or by a person?**

An eval runs prompts through a model and scores each output against a golden answer, which is the reference for a correct response. The Claude Cookbook recipe "Building evals" (March 3, 2024), written with the Anthropic Python SDK, shows that the shape of the expected answer decides how the scoring can be done.

*Choose exact-match code when one short string is right.* The recipe's leg-counting task tells Claude to return just a number and stores golden answers such as `"5"`. The whole grader is then:

```python
def grade_completion(output, golden_answer):
    return output == golden_answer
```

For these integer-only replies, the call to `client.messages.create` sets `max_tokens=5`.

*Look beyond code when answers are free-form.* Open-ended questions, like those put to a general-purpose chat assistant, can be answered in many different ways, and code cannot grade such varied text. Human grading is one way to score them. Three things change with that choice:

- **Token limit.** The recipe's open-ended eval raises `max_tokens` to 2048 for its free-form answers.
- **Golden answer.** The most useful thing to give a human grader is a set of instructions on what to look for in the model's output.
- **Final step.** No function returns the grade. The developer either compares outputs with golden answers personally, or writes both to a CSV file and passes it to another human grader.

The recipe calls code-based grading by far the best method when the eval allows it, because it is fast and highly reliable. Human grading works on almost any task but is slow and expensive, and the recipe offers model-based grading, in which Claude does the scoring, as a third method.